Image Upscaler is a plugin listed in the Claude marketplace. It takes an image from the user's MegaScenes library and enlarges, enhances and sharpens it. Two scale factors appear in the listing, 2x and 4x, and the uses it names for the larger image are print, wallpapers and 4K screens. The marketplace page for the plugin offers an "Add to Claude" link.